**Does the advanced MCP course spend equal time on each transport?**

*I've worked with Model Context Protocol servers for a while, and what I really want to study is the HTTP side, especially state. I assumed that Claude Academy's advanced course gives each transport one lesson and moves on. Will I get enough depth?*

The split is uneven, and it favors what you're after. "Model Context Protocol: Advanced Topics" teaches two MCP transports, STDIO and StreamableHTTP. STDIO gets a single lesson, "The STDIO transport". StreamableHTTP gets three: "The StreamableHTTP transport", "StreamableHTTP in depth", and "State and the StreamableHTTP transport". The last of those is the one that deals with state. All four lessons are in the "Transports and communication" section, following "JSON message types".